Uploading a file from a Go program means issuing POST /v1/files and receiving `(*anthropic.FileMetadata, error)` in return. In the Anthropic Go SDK, the method for this is named `Upload`, not `New` as it is for messages, batches and skills. The full call is `client.Files.Upload`, with a context and an `anthropic.FileUploadParams` value as arguments.

```go
// ctx is a context.Context; params is an anthropic.FileUploadParams
metadata, err := client.Files.Upload(ctx, params) // POST /v1/files
```